# How to install packages from your organization's mirror in Claude Science (Pro, Max, and Ultra)

A package mirror is your organization's own source for packages. In the Claude Science virtual machine on your own computer, Claude can install Python and conda packages from one.

**Before starting,** confirm that the Claude desktop app is version 19.9903.1 or later. Use version 19.28495 or later if the mirror's name ends in `.lan`, `.internal`, `.local`, or `.home.arpa`, or points to a private network address.

1. Open **Science** in the sidebar of the Claude desktop app, or **Settings > Capabilities** if the sidebar has no **Science** entry. Fill in **Package mirror** under **Your computer**.
2. In **Settings > Capabilities**, turn on **Use the internet while making files** (**Allow network egress** in some accounts). Add the mirror's host if allowed sites are set to **None**.
3. For a mirror that needs a login, go back to **Package mirror**, select **Add** next to **Your login**, and save your username and password or token. Each person adds their own login.
4. Restart the Claude desktop app on each computer.

Team and Enterprise plans handle steps 1 and 2 differently: an Owner completes them in **Organization settings > Capabilities**, saving the addresses under **Code execution** with **Add** next to **Organization package mirrors**.

Once a mirror is saved, installs in the virtual machine fail whenever it can't be reached. Being off your organization's VPN is one example.

HIPAA organizations are an exception, because Claude doesn't use the mirror in the virtual machine for them. With **Domain allowlist** set to **Package managers only**, packages there come from public sites such as PyPI.